To expose an existing MCP server through an Anthropic MCP tunnel, the user supplies three parts of its address and nothing more: scheme, host and port, written as `scheme://host:port`. The port cannot be left out. Appending a path such as `/mcp` gets the value rejected at config load, even when the server serves at that path. The sample upstream in the `/create-docker-mcp-tunnel` quickstart follows the rule:

```yaml
routes:
  echo: http://hello-mcp:9000
```

The component that enforces this format is mcp-proxy, Anthropic's tunnel proxy.